**Q: My team built a lot of custom skills on our Claude Team plan. Skills are off now that we've migrated to Enterprise. Do we have to rebuild them all?**

No rebuilding is needed. Migrating from Team to Enterprise doesn't delete custom skills; they stay in your organization even while the capability is turned off. As soon as an admin re-enables skills on the Enterprise plan, the ones your members created earlier become usable again. This holds beyond skills. For the other capabilities that are off by default on Enterprise, the underlying data is kept too, and switching the setting back on restores access to the existing content.